# Code review: a Claude Code PreToolUse hook that mixes two output styles

The submitted bash script is a Claude Code hook for `PreToolUse`, the event that fires before a tool call executes. Its blocking branch reads:

```bash
echo '{"hookSpecificOutput": {"hookEventName": "PreToolUse", "permissionDecision": "deny", "permissionDecisionReason": "Use rg instead of grep for better performance"}}'
exit 2
```

**Comment 1: choose one approach.** The branch prints JSON and also exits 2. A hook should either exit 2 with a stderr message to block, or exit 0 with a JSON object on stdout for structured control. Exit codes can do no more than block or stay silent, and JSON exists for cases that need more.

**Comment 2: the JSON fix.** Keep the `echo` line and change the last line to `exit 0`. The `"deny"` value makes Claude Code cancel the tool call, and Claude is given the `permissionDecisionReason` text about using `rg`.

**Comment 3: the exit code fix.** When a plain block is enough, drop the JSON and follow this pattern, shown here for "drop table":

```bash
#!/bin/bash
INPUT=$(cat)
COMMAND=$(echo "$INPUT" | jq -er '.tool_input.command // ""') || { echo "Blocked: can't read hook input" >&2; exit 2; }

if echo "$COMMAND" | grep -qi "drop table"; then
  echo "Blocked: dropping tables is not allowed" >&2
  exit 2
fi

exit 0
```

Whatever goes to stderr becomes Claude's feedback. The script also blocks when `jq` can't read the input, whereas an absent command turns into an empty string and produces no decision.